Priya is writing a parser for an event-ticketing company that logs every browser step an assistant requests. She needs to know which fields each step carries and how to tell who asked for it.

In the beta Messages API of the Claude platform, each browser action call is a tool use block. It has `type: "tool_use"`, an `id` string matching the pattern `^[a-zA-Z0-9_-]+$`, an `input` object with the action's arguments, a `name` such as `"scroll"` or `"switch_tab"`, and `toolset_name: "browser"`. An optional `caller` field says which party invoked the call: the model directly, or a server tool on its behalf.

A scroll call, with an example `id`:

```json
{
  "type": "tool_use",
  "id": "call_7",
  "name": "scroll",
  "toolset_name": "browser",
  "input": {
    "scroll_direction": "down",
    "target": {"type": "coordinate", "x": 300, "y": 200}
  }
}
```

Since `caller` is optional, Priya's parser must accept blocks without it.